A security engineer named Jonas notices that two build machines with identical managed settings treat another team's Claude Console API key differently. On one machine, that other organization's settings apply in full. On the other, only part of them takes effect.

Both machines list only Jonas's organization in `allowedAdminConsoleOrgUUIDs`, the managed setting that names an Enterprise Admin Console organization on computers that need an API key. While a developer isn't signed in to that organization, a Claude Console key can get its own organization's server-managed settings. Claude Code 2.1.337 and later limit those settings when the organization isn't in the list. In versions before 2.1.337, they apply without these limits.

Jonas updates both machines to 2.1.337 or later. Then no session loads an unlisted organization's MCP servers, and `claude -p`, the Agent SDK, and the VS Code extension apply only its restrictions.